**Who inspires Respiro creator Kostiantyn Vlasenko**

Kostiantyn Vlasenko, who built the iOS stress management app Respiro, named two inspirations in the May 1, 2026 Claude Code Day Zero Questionnaire, a set of questions that Anthropic's "Day zero: founder stories" series asks founders. The first was LeBron James, for his discipline, consistency and long-term mindset. The second was Warren Buffett, whom Vlasenko credited with patience, consistency and clarity of thinking over decades. He summed up: "I really admire people who achieve greatness not by luck, but by staying consistent for a very long time."